Writing the on-call runbook for a car-dealership follow-up agent, an engineer reaches the entry on dealer credentials and has to say where they live and what to do when something goes wrong.

With Linked billing, in the Claude Platform OAuth beta, whoever holds a dealer's access token can bill that dealer until the token expires. The access token, the refresh token and both expiry times therefore belong in a secret store that only the refreshing service can read.

The runbook separates two incidents:

- **A token leaked**, say into a support ticket: unlink the dealer first, and then link them again.
- **A refresh token was lost**, say by a bad migration: link the dealer again.

The first case has the extra step, and its order matters: the unlink precedes the new link.